**Static API key** is the **Credential kind** for bearer token authentication to Amazon Bedrock in Claude Desktop on 3P (third-party inference). With it selected, the administrator enters an **AWS region** such as `us-west-2` and puts the Amazon Bedrock API key in **AWS bearer token**. **Bedrock base URL** and **Bedrock service tier** are optional, and the AWS profile fields and SSO fields are hidden. The key is a long-lived shared secret, so this approach is not recommended for broad rollout.